A tutoring agency accepts both Stripe and PayPal on its Zoho Books invoices, and its administrator needs to work out which processor's settlement belongs to which invoice. The Zoho Books connector has no bank feed, but the month-end-prep skill in Anthropic's Small Business plugin uses two things it does supply for settlement matching. The first is `list_customer_payments` for the month, which returns payments recorded against invoices with `payment_mode` and `reference_number`; a processor payout that was recorded as a customer payment appears there. The second is the invoice field `payment_options.payment_gateways`, which shows the gateways (Stripe, PayPal) an invoice was set up to accept. That field tells Claude which processor's settlement to expect for the invoice.